**Q: To change a workspace's rate limit with the Anthropic Go SDK, I pass the workspace ID as the string argument, just like when listing limits, right?**

No. `client.Organization.Workspaces.RateLimits.List` takes the workspace ID as its string argument, but `client.Organization.Workspaces.RateLimits.Update` takes the rate limit ID. In the Anthropic Go SDK (anthropic-sdk-go), the arguments to `Update` are a `context.Context`, `rateLimitID string`, and a value of type `anthropic.OrganizationWorkspaceRateLimitUpdateParams`. It sends POST /v1/organizations/workspaces/{workspace_id}/rate_limits/{rate_limit_id} and returns `(*anthropic.WorkspaceRateLimit, error)`. The path holds two IDs, and the positional string is the last one. Both IDs are plain strings, so the Go compiler will not catch a swap.

```go
var params anthropic.OrganizationWorkspaceRateLimitUpdateParams // the update's parameters
limit, err := client.Organization.Workspaces.RateLimits.Update(ctx, rateLimitID, params)
```